`share-content-change` is a screen share event in the Zoom Video SDK for Web. It fires when the sharer switches windows or tabs, and its payload holds a single field, `userId`, typed as a number. The event is documented in the events reference of the Zoom plugin, a partner-built Claude plugin in the anthropics/knowledge-work-plugins repository. Handlers are registered with `client.on`:

```typescript
client.on('share-content-change', (payload: {
  userId: number;
}) => {});
```